An agent built on Claude accumulates two kinds of state over a long task, and each suits a different format. General progress and context fit freeform notes, which can live in a plain text file like `progress.txt`. Information with a fixed shape, including task status and test results, benefits from having its schema requirements made explicit to Claude, which is the reason to keep it in JSON or a similar structured format.